**Q: Per-subagent effort in Claude Code: possible? What wins if my session has a different level?**

Yes, through the `effort` frontmatter field, which sets the effort level used when the agent runs as a subagent. The options are `low`, `medium`, `high`, `xhigh`, and `max`, although which of them are available depends on the model.

```yaml
---
name: code-reviewer
description: Reviews code for quality and best practices
effort: high
---
```

As for precedence, the subagent's `effort` beats the session's effort level. It does not beat the `CLAUDE_CODE_EFFORT_LEVEL` environment variable, so if the field seems to have no effect, check whether that variable is set.